One participant finishing a trial and the whole trial ending are distinct events. The first happens once that person has gone through every phase, up to and including the final visit or final scheduled procedure listed in the Schedule of Activities (SoA, Section 1.3). The second happens when the final SoA visit or procedure has been completed across the trial globally. Both definitions come from customizable example wording in Section 4.4 of the NIH/FDA protocol template, which ships with the clinical-trial-protocol skill in Anthropic's anthropics/healthcare repository.